Writing a definition once and running it many times is possible on both sides of a Claude Managed Agents setup. A developer with a spreadsheet-producing agent and a slide-producing agent can give them one shared sandbox definition, because an environment config can be reused across agents. Each agent's own tools, skills, model and system prompt can likewise serve many runs, since they live in the reusable, versioned agent config.